**A commerce platform's own MCP server in Claude Commerce Agents**

A commerce platform's own MCP server for catalog, cart or checkout is called server-side from a backend method in Anthropic's commerce-agents design. On Managed Agents, the hosted path, the manifest mounts that server beside the role's server, meaning the storefront or merchant MCP server. Provenance gates, safety checks that run inside the tool call, continue to stand in front of every write.